**Questions and answers about SEP-1699**

*What is SEP-1699?*
It is a Model Context Protocol (MCP) proposal of the Standards Track type, titled "Support SSE polling via server-side disconnect". SSE stands for server-sent events. Jonathan Hefner is its author, and its creation date is 2025-10-22.

*Which part of MCP does it change?*
It changes the Streamable HTTP transport, in order to mitigate issues with long-running connections and with resumability. A server may disconnect at will once it has sent an event ID to the client, and the client then attempts to reconnect as it would after a network failure.

*Can an implementer treat it as the current rulebook?*
No. The proposal has reached Final status, and it is kept as a historical record of the design at the time of acceptance. Anything that changed in the protocol after finalization is missing from it. The current MCP specification and its changelog are the authoritative requirements.

*How does it relate to SEP-1335?*
SEP-1699 supersedes SEP-1335, but only in part.

*Does a client that follows SEP-1699 break when it connects to an older server?*
It does not. For a new client paired with an old server, the proposal lists no changes and no backward incompatibility.

*Is the opposite pairing equally unconditional?*
No. An old client paired with a new server is free of backward incompatibility if that client already implements proper SSE resuming logic.

*What keeps clients from hammering a server that disconnects them?*
The server SHOULD send an SSE event with a `retry` field indicating how long to wait before reconnecting, and clients MUST respect that field.